**`speed: "fast"` and Claude Opus 4.7**

`speed: "fast"` requests fast mode, and it stopped working on Claude Opus 4.7 on July 24, 2026. A request to `claude-opus-4-7` with that setting returns an error. There is no fallback to standard speed, in contrast to Claude Opus 4.6, where the request does fall back. The model was not withdrawn: Claude Opus 4.7 stayed available at standard speed. Developers who wanted to keep fast mode were told to migrate to Claude Opus 5 or Claude Opus 4.8.